Deshawn's Claude API assistant for a data team has accumulated dozens of narrow tools, each written for one specific chore. Every time someone asks for something slightly new, nothing matches and he writes yet another one.

His assistant is an agent, meaning Claude gets a goal plus tools and works out how to combine them. The key principle for building an effective agent is to provide reasonably abstract tools rather than hyper-specialized ones. An abstract tool is generic and flexible, such as one that runs any command or reads any file.

Claude Code demonstrates the principle. It has tools like `bash`, `read` and `edit`, and it has no "refactor code" tool. Claude figures out how to refactor using the basics. Deshawn can replace his single-purpose tools with general ones that Claude can combine for requests he never planned for.